The quality and speed of quantitative research are what give one global trading firm its edge, according to Anthropic's customer case study "Frontier intelligence a trading firm can trust." The firm prices and trades a wide range of financial instruments, and it builds the models, strategies and systems that do this. The company in that case study is Jane Street.